**Why does the same login appear under several organizations in my Compliance API data?**

*We pull the Activity Feed for each linked organization, and one sign-in shows up in more than one of them with different IDs. Is this a bug?*

It is expected. The Compliance API Activity Feed (`GET /v1/compliance/activities`) records sign-ins, sign-outs, and some setting changes once for the parent organization. It then records a copy for every linked organization that the activity applies to.

Each copy is a separate entry with its own `id`, so it will not match the original's ID. The `organization_id` on a copy names the organization that received it. Activities from before December 2026 have no copies.